A Community listing limits what an MCP App can do for people who install a directory connector from it in Claude. They get neither entry points, which open the app from the **Artifacts** page, nor embedded websites, which load the developer's site in an `<iframe>` inside the app. This holds even if both worked during testing with a custom connector. For a directory connector, these two capabilities are available only under a Verified listing.